**Q: We've tweaked our Claude Managed Agent a bunch of times and I've lost track. Can PHP show me the history with timestamps?**

It can. Each update that changes an agent creates a new version, and the PHP SDK lists them through `$client->beta->agents->versions->list()` in the beta namespace. Pass the agent ID and chain `pagingEachItem()` to iterate over all versions:

```php
foreach ($client->beta->agents->versions->list($agent->id)->pagingEachItem() as $version) {
    echo "Version {$version->version}: {$version->updatedAt->format(DateTimeInterface::ATOM)}\n";
}
```

Every item has a `version` property and an `updatedAt` property. `updatedAt` is a date you call `->format()` on, and `DateTimeInterface::ATOM` works as the format. The loop prints one line per version, pairing the version with its update time.